An evaluation log is easier to interpret later when it records precisely which model version produced each result. For Claude Haiku 4.5 on the Claude API, the way to request an exact, pinned version is to pass the full ID with its date suffix: `claude-haiku-4-5-20251001`. Dropping the suffix gives `claude-haiku-4-5`, which also works on the Claude API, because it is a convenience alias that resolves to that same pinned snapshot.